WG Leads in the Skills Over MCP Working Group (WG), part of the Model Context Protocol (MCP) project, act autonomously on meeting logistics and scheduling, on proposal prioritization within the group, and on triage and closure of in-scope SEPs, the last with documented rationale. Scope expansion is different and requires Core Maintainer approval. Approval of new WG Members comes from WG Member sponsors.